A systems integrator installs the same Slack administration tool for several clients. At one client, a dental supply wholesaler, the tool's usage gauge stays blank although the key, scope, and headers all look right.

The gauge reads the `anthropic-ratelimit-requests-limit`, `anthropic-ratelimit-requests-remaining`, and `anthropic-ratelimit-requests-reset` headers of the Claude Tag API, a beta limited to Claude Enterprise organizations. Those headers appear only after the API checks a request against a rate-limit budget, and some organization-level refusals come earlier:

- The organization doesn't have the API, so every request returns `404`.
- The organization isn't enabled for changes, so it gets an access error.
- The organization has a restricted compliance configuration, which also yields an access error.

A blank gauge here says nothing about remaining allowance. The integrator should read the response's status and error, and have the tool display that refusal in place of the gauge.